Session stalls in self-hosted Claude Managed Agents trace back to one of two conditions. Either no worker is polling the session's environment, or the session's memory stores failed to mount. A worker is the process that runs tools such as `bash`. Its absence is easy to overlook: Claude goes on replying and the session raises no error, but progress halts at the first call that requires a worker. The session picks up again once a worker runs that call.